A crossword-clue generator spreads work across several Claude models in rotation. When one refuses, the next model in the rotation gets the request plus the refusal's token. Some of these retries go through, while others return a 400 `invalid_request_error` that names the model:

```text
fallback_credit_token: is not valid for model `{model}`
```

The token is from fallback credit, a Claude API beta (`fallback-credit-2026-07-01`) that credits a retry for the part the first model read from its cache. It redeems only on a model that is a permitted fallback for that particular refusal, and a blind rotation sometimes lands outside that set.

The developer can route the retry to one of the permitted fallback models and keep the token. If the rotation's choice matters more than the credit, send the retry to that model with no token.